**How an MCP extension gets into `specification/stable/`**

Moving an extension's specification to `specification/stable/<name>` and publishing its first Stable revision both wait for a proposal to reach Final. That proposal may come from the Working Group or from one of the Extension Maintainers (the listed maintainers of the extension's repository), and it is reviewed and accepted the way a Standards Track SEP is. In the Model Context Protocol lifecycle set by SEP-3392 (created 2026-09-25), it is an Extensions Track SEP, the second one the extension goes through. Publishing that first revision is the Extension Maintainers' job.